Kwame builds a PHP help-desk assistant on Claude. Once a customer has chosen an order, a refund tool should become available, and it should disappear after the refund is issued. His workaround was to start a new conversation with a different tool list each time.

Mid-conversation tool changes address this need, and the Anthropic PHP SDK gained the pieces over two releases. Version 0.40.0 (2026-07-24) added tool addition and removal blocks, together with `tool_change` events. Version 0.41.0 (2026-08-06) added the beta itself, named `mid-conversation-tool-changes-2026-07-01`.

Kwame should upgrade to 0.41.0 or later to have both the blocks and the beta value. The date inside the beta name, 2026-07-01, is part of the identifier and differs from both release dates. The feature arrived as a beta.